Testing a laundromat chain's help widget offline requires a fake event feed, and the developer is unsure how to arrange the canned events so that they resemble a real Claude Managed Agents turn with text appearing gradually.

On a connection that has live previews enabled through `event_deltas[]=agent.message`, a normal turn has a fixed order:

```text
session.status_running
span.model_request_start
event_start
event_delta   (repeated)
agent.message   (buffered)
span.model_request_end
```

The span events mark the start and end of model inference, and the preview sits between them. `event_start` announces the message, the `event_delta` events carry fragments, and the complete buffered `agent.message` lands before `span.model_request_end`. This order describes normal turns only. A second fixture should cover an errored or interrupted turn, where the buffered message may be absent while `span.model_request_end` still arrives.